With memory stores in use, a self-hosted worker for Claude Managed Agents (beta) has more to satisfy than the base host requirements. A memory store attaches to a session, and the worker keeps a local copy of it under `/mnt/memory/<store>/`. The base list, which includes a Linux or macOS host with `/bin/bash`, does not cover what stores require. On macOS, prepare the host before you use them.